Before a music festival opens, its developer wants two guardrails on the stage-scheduling agent: the tool that wipes a day's lineup stays off, and the tool that moves a headliner waits for the organizer. He writes both settings from memory, as `clear_day` and `move_act`.

Either guardrail can fail unnoticed in Claude Managed Agents on Amazon Bedrock (beta). The AgentCore Gateway that supplies MCP tools names them `<target>___<tool>`, so on a target called `lineup` the real names are `lineup___clear_day` and `lineup___move_act`. A name in the MCP toolset's `configs` (C#, Go: `Configs`) that matches no tool raises no error. The tool he meant to disable can stay enabled. Under the `auto` permission policy, where a call can run, wait or be denied, or under `always_allow`, the call he meant to hold can run unapproved.

He should replace both names with the exact ones from the gateway's tool list.